**Decision Guide: Choosing Where the Claude Apps Gateway Sends Inference**

The Claude apps gateway, introduced by Anthropic on June 29, 2026, is a self-hosted control plane for Claude Code. It holds the organization's upstream credential and routes inference onward. These questions cover the routing choices.

**Which provider should serve inference?** Three destinations are supported: the Claude API, Amazon Bedrock, and Google Cloud.

**Is failover needed?** Failover between providers is available as an option.

**Does the choice affect what reaches Anthropic?** Yes. Unless the gateway is configured to use the Claude API, it does not send inference traffic or usage data to Anthropic.

**Where is the upstream credential set up?** It is set up at deployment. The administrator downloads the Claude Code CLI binary and points `gateway.yaml` at the upstream credential and at the OpenID Connect (OIDC) issuer used for sign-in. The remaining deployment step is registering one OIDC app in the Identity Provider, the system that developers are authenticated against.

**What about developers who build their own gateways?** Anthropic said in the June 29, 2026 announcement that it was also publishing the protocol that the Claude apps gateway uses. Its stated purpose was to let other gateway developers implement the same features.